Tobias heard a colleague describe putting a whole team of agents on a project in Claude Code. He tried to do the same on a fresh install and found that the capability wasn't switched on.

The feature is called agent teams. It is experimental and disabled by default, so a new installation of Claude Code doesn't offer it until he opts in. Setting the environment variable `CLAUDE_CODE_EXPERIMENTAL_AGENT_TEAMS` to `1` enables it. Tobias works in Windows PowerShell, where a trial for one terminal session looks like this:

```powershell
$env:CLAUDE_CODE_EXPERIMENTAL_AGENT_TEAMS = "1"
claude
```

The assignment prints nothing on success. He can confirm it with `echo $env:CLAUDE_CODE_EXPERIMENTAL_AGENT_TEAMS` in the same shell.